**Q: What happens in the analysis step of the earnings-analysis skill, and how long is it supposed to take?**

The earnings-analysis skill, part of the earnings-reviewer agent plugin in Anthropic's financial-services GitHub repository, budgets Phase 2 (Analysis) at 2-3 hours. The phase covers four kinds of work. It runs a beat/miss analysis for each key metric, meaning a check of whether the company's reported results came in above or below estimates. It breaks results down by segment, geography and product. It analyzes margins and guidance. It also updates the financial model and estimates. For the detailed analysis framework, the skill refers to its file `references/workflow.md`.